Arjun writes small scripts that approve or adjust Claude Code's tool calls automatically for his platform team. He wanted to know what happens if Claude Code's own permission check breaks partway through, after his script has already weighed in.

Claude Code 2.1.323 changed the answer for two kinds of hook, which are scripts that run at set points around a tool call.

If a `PreToolUse` hook returned "allow" and the tool's permission check then fails with an error, Claude Code decides the call as if no hook had answered. The hook's approval does not carry the call through.

If a `PermissionRequest` hook rewrote the tool's input and the permission check fails on that rewritten input, Claude Code asks again. Where nobody can answer, it refuses the call. Arjun's unattended runs would hit that refusal.